**Review comments on a cleanup plan for Claude Managed Agents sessions**

A teammate proposed this nightly cleanup for a Claude Managed Agents (beta) deployment:

> 1. Delete every session older than a week.
> 2. Afterward, export events and output files for the team's records.
> 3. Treat everything related to the session as removed.
> 4. Where deletion fails, archive the session to clear its history.

**On step 1.** A session whose status is `running` cannot be deleted, so the job has to skip those. Deleting sessions you no longer need is otherwise sound, since history stays until the session is deleted.

**On step 2.** The order is backward. Files that a session produced are deleted along with it, so download the ones you want first. Events need the same treatment: copy them to your own logs through the events API before the delete.

**On step 3.** Three things outlive the session: files you uploaded, memory stores, and vaults. Each needs its own deletion. If any of these agents use a self-hosted sandbox, the copies of tool inputs and outputs on our infrastructure are also ours to retain or remove. That sandbox matters for monitoring too, because an `agent.tool_use` event can be waiting on it for a tool's result.

**On step 4.** Archiving keeps a session's history, so it clears nothing.

**Missing from the plan.** Sandbox state has its own clock. It is kept for 30 days, counted from when the sandbox is created.